Subcontractors join a construction firm's project channel as Slack guests, and the site manager long ago restricted Claude around guests there. A developer is now writing Terraform for that channel and plans to declare just the model and the instructions.

That plan would remove the restriction. In Claude Tag (beta, Claude Enterprise organizations only), the setting is `guest_policy`, and it's one of the five settings that the Anthropic Terraform provider clears when they're missing from `settings`. Clearing a `guest_policy` of `restrict` can let Claude answer while a Slack guest is in the channel. The channel inherits the setting from then on, and the stored value can't be recovered.

The developer should declare `guest_policy` in the `settings` of the `anthropic_beta_claude_tag_slack_channel` resource. It's an object in the API and takes a different form in Terraform, so the Terraform Registry page for `anthropics/anthropic` is the place to check how to write it.